A developer who does not want to write an agent loop, handle tool execution, or supply a runtime has three Anthropic options that provide those pieces: Claude Code, the Claude Agent SDK, and Claude Managed Agents. A developer who prefers to issue every Claude API request and deal with every response directly should look at the other group, which consists of the `ant` command-line tool, the client SDKs for languages such as Python and Go, and the libraries that expose Claude through other frameworks.